# Architecture decision record: a no-thinking route for ticket tagging on Claude

**Context.** Our tagger labels support tickets through the Claude Messages API, and we want no thinking before the label. The job may later run on a cloud provider. Thinking has stable status on the Claude API, Amazon Bedrock, Amazon Bedrock (bedrock-runtime), Claude Platform on AWS, Microsoft Foundry, and Claude Models on Google Cloud in both the Anthropic managed and Google managed forms. It is eligible for ZDR (zero data retention), with restrictions that apply to Covered Models. The open question is which model to use.

**Option A: Claude Opus 4.8 or Opus 4.7.** These models think only when `thinking` is `{"type": "adaptive"}`, the mode where Claude determines how much to think. Leaving the field out is enough, and `"disabled"` is accepted as well. Budgeted extended thinking (`"enabled"`) returns a 400 error.

**Option B: Claude Sonnet 5.** It thinks adaptively when the field is missing, so the off state must be explicit. `"disabled"` does that without the effort limit found on Claude Opus 5 and Claude Haiku 5.5. `"enabled"` returns a 400 error.

**Option C: Claude Sonnet 5.5.** Also adaptive by default, it refuses `"disabled"` and `"enabled"` with a 400 error. `{"type": "between_tools"}` removes up-front thinking at `low`, `medium`, or `high` effort (the setting for how much work goes into the response) and fails with a 400 error at `xhigh` or `max`. No other model accepts that type.

**Decision.** Option B:

```json
{
  "model": "claude-sonnet-5",
  "thinking": {"type": "disabled"}
}
```

**Consequence.** Changing the model to Sonnet 5.5 requires changing `type` to `"between_tools"` in the same release.